**An agent registration from a stale copy of a mod**

Code in a Claude Code mod can outlive its module: a hook that hasn't returned keeps running in the old copy after the mod is reloaded or unloaded. If that leftover code calls `$.agent.register`, the call is rejected and no agent is registered. An uncaught rejection also makes the hook fail, so Claude Code skips it. After the mod's name, the message reads `$.agent.register refused: the hooks module that made the call is no longer loaded (it was reloaded or removed)`. Making the call in the `session.start` hook registers the agent from the copy that stays loaded.